**Worked count: the 19 tools of Belvo MCP**

Belvo MCP is a connector in the Claude marketplace that gives Claude the use of a person's own financial information. Its 19 tools are easier to remember when they are sorted by prefix and added up group by group.

Start with the prefix `fiscal_`, which six tools share:

- `fiscal_list_financial_statements`
- `fiscal_list_invoices`
- `fiscal_list_tax_compliance_status`
- `fiscal_list_tax_retentions`
- `fiscal_list_tax_returns`
- `fiscal_list_tax_status`

The running total is 6. A second group of six begins with `open_finance_`:

- `open_finance_list_accounts`
- `open_finance_list_bills`
- `open_finance_list_investments`
- `open_finance_list_owners`
- `open_finance_list_transactions`
- `open_finance_search_transactions`

That brings the total to 12. Next come two pairs, one for each of two national record types. IMSS records are a Mexican record type that the connector covers, and their tools are `imss_list_current_employments` and `imss_list_employment_records`. INSS records are a Brazilian record type, served by `inss_list_employments` and `inss_list_owners`. Adding these four tools gives 16.

Three tools belong to none of the four families: `get_connection_link`, `list_connections` and `list_products`. With them the count reaches 19, so the full sum is 6 + 6 + 2 + 2 + 3.

The names follow a regular pattern. Seventeen of the 19 contain the verb `list`. The two exceptions are `open_finance_search_transactions`, which uses `search`, and `get_connection_link`, which uses `get`. The word `owners` ends two names in different families, `inss_list_owners` and `open_finance_list_owners`, so the prefix is what tells them apart.